**What are my MCP options once a Managed Agents session runs on a self-hosted environment?**

You have three in Claude Managed Agents (beta):

1. Connect to public MCP servers.
2. Connect to private MCP servers through an MCP tunnel, which governs how Anthropic reaches servers in your network.
3. Go without a tunnel: wrap the MCP server as custom tools and have your worker serve them. The worker is the process on your infrastructure that claims sessions and runs their tool calls.

When both execution and tool access have to remain inside your boundary, pair the self-hosted environment with an MCP tunnel. Self-hosting covers where the code runs, and the tunnel covers the path to your MCP servers.